A site reliability engineer reviewing a design for one-container-per-conversation asks the obvious questions: who starts a container when a new user shows up, who sends each message to the correct one, and who removes the ones nobody is using anymore?

In the Kubernetes tier of the Claude Agent SDK hosting cookbook (anthropics/claude-cookbooks), a single component called the gateway does all three. It is a FastAPI service that talks to the Kubernetes API to manage pod lifecycles. It creates agent pods on demand, routes traffic arriving at `/sessions/{id}/messages` to the pod that belongs to that session, and cleans pods up when their sessions go idle. The gateway exists because each user session gets its own agent pod, so something has to handle creation, routing and cleanup. To know which pod serves which session, it keeps a mapping in Redis.